**Event order for a streamed compaction response**

*Writing a unit test with mocked stream events. What sequence should I fake for the summary block?*

Mock two content events and no deltas. When you stream on-demand compaction, the beta Claude API feature (header `compact-2026-09-04`) that returns a conversation summary as a `compaction` block, the block arrives whole:

1. One `content_block_start` event, carrying the complete block with its summary and signature.
2. A `content_block_stop` event.

No `content_block_delta` events are sent, so the code under test has to take the block from the start event instead of assembling it from pieces. Add a case with `ping` events as well: they can show up before `content_block_start` or between it and `content_block_stop`, and your parser should tolerate both positions.